**Q: Is there an Endor Labs plugin for Claude Code? I searched the marketplace and wasn't sure which listing was the right one.**

Yes. The listing you want is the Endor Labs Agent Kit, which sits in the Claude plugin marketplace under the identifier `ai-plugins` and is also described there as Endor Labs AI Plugins. Both names refer to the same plugin. Its summary line reads "Endor Labs workflow agents and setup for Claude Code," which covers its two parts: agents for Endor Labs workflows, and the setup needed to use Endor Labs from inside Claude Code. The listing's address is https://claude.com/marketplace/plugins/ai-plugins.